**Opening and closing the browser in a synchronous Playwright script**

A synchronous Python test of a local web app starts from `sync_playwright()`, launches Chromium with `headless=True` and finishes by calling `browser.close()`. Headless launch and closing the browser once finished are both stated as things to do always. These instructions to Claude come from the webapp-testing skill, which Anthropic publishes in the anthropics/skills repository on GitHub.

```python
with sync_playwright() as p:
    browser = p.chromium.launch(headless=True)
    page = browser.new_page()
    browser.close()
```